**Worked example: taking one person out of an RBAC Group with curl**

An administrator at a Claude Enterprise organization wants to remove a colleague from an RBAC (role-based access control) Group using the Claude API. The RBAC Groups API is limited to Claude Enterprise organizations, so the administrator's organization qualifies. The group was not provisioned by an identity provider, which matters because the membership of groups with source type `"scim"` cannot be changed through the API.

The Remove RBAC Group Member endpoint needs two string values in its path. The administrator stores the group's ID, which fills `rbac_group_id`, in the shell variable `RBAC_GROUP_ID`. The colleague's ID, which fills `user_id`, goes in `USER_ID`. With the API key in `ANTHROPIC_API_KEY`, the call is:

```bash
curl https://api.anthropic.com/v1/organizations/rbac_groups/$RBAC_GROUP_ID/members/$USER_ID \
    -X DELETE \
    -H 'anthropic-version: 2026-10-21' \
    -H "Authorization: Bearer $ANTHROPIC_API_KEY"
```

The `-X DELETE` flag sets the HTTP method. The `anthropic-version` header is an optional string, sent here as `2026-10-21`. The last header passes the API key as a bearer token.

When the removal succeeds, the status is HTTP 200 and the body looks like this:

```json
{
  "rbac_group_id": "rbac_group_012rppKaSVsmTo6NqRDXQXNF",
  "type": "rbac_group_member_deleted",
  "user_id": "user_01WxYzAbCdEfGhJkMnPqRsTu"
}
```

The administrator reads the three values as a record of the removal: the group `rbac_group_012rppKaSVsmTo6NqRDXQXNF`, the user `user_01WxYzAbCdEfGhJkMnPqRsTu`, and the marker `rbac_group_member_deleted`.